# How to take an organization snapshot with the Anthropic Go SDK

This procedure collects rate limits, the IP allowlist, daily activity and a usage report using beta methods in `anthropic-sdk-go`. It assumes that `client` is the SDK client, `ctx` is a `context.Context`, and each query variable holds the params type named in its step. Check `err` after every call.

**1. List the rate limits.** `rlQuery` is an `anthropic.BetaOrganizationRateLimitListParams`.

```go
limits, err := client.Beta.Organization.RateLimits.List(ctx, rlQuery)
```

This sends GET /v1/organizations/rate_limits, and `limits` is a `*pagination.PageCursor[anthropic.BetaOrganizationRateLimit]`. No method besides `List` exists on this organization-level resource.

**2. Read the IP allowlist.** `ipQuery` is an `anthropic.BetaOrganizationIPAllowlistGetParams`.

```go
allowlist, err := client.Beta.Organization.IPAllowlist.Get(ctx, ipQuery)
```

The call is GET /v1/organizations/ip_allowlist, and `allowlist` is a `*anthropic.BetaIPAllowlist`. Leave `IPAllowlist.Update` out of a snapshot tool. It POSTs an `anthropic.BetaOrganizationIPAllowlistUpdateParams` to the same path, changes the allowlist, and returns the same type as `Get`.

**3. Fetch activity summaries.** `sumQuery` is an `anthropic.BetaOrganizationAnalyticsSummaryListParams`.

```go
days, err := client.Beta.Organization.Analytics.Summaries.List(ctx, sumQuery)
```

Behind this is GET /v1/organizations/analytics/summaries. The variable `days` has the type `*pagination.PageCursor[anthropic.BetaAnalyticsSingleDayActivitySummary]`.

**4. Fetch the usage report.** `repQuery` is an `anthropic.BetaOrganizationAnalyticsUsageReportListParams`.

```go
report, err := client.Beta.Organization.Analytics.UsageReport.List(ctx, repQuery)
```

GET /v1/organizations/analytics/usage_report answers this one, and `report` is a `*pagination.ReportPageCursor[anthropic.BetaAnalyticsUsageReportTimeBucket]`. A helper written for the `PageCursor` results of steps 1 and 3 won't accept this value, because `ReportPageCursor` is a separate type.